**Q: How do I make Claude Sonnet 5.5 think harder or less hard?**

Set an effort level. On Claude Sonnet 5.5 (`claude-sonnet-5-5`), extended thinking is adaptive, meaning that the model decides how much to reason on each request, and you steer it with `output_config={"effort": ...}` rather than with a token budget.

The accepted values are `"low"`, `"medium"`, `"high"`, `"xhigh"` and `"max"`. A request that sets no effort gets the default, `"high"`. In the Anthropic Python SDK:

```python
import anthropic

client = anthropic.Anthropic()
response = client.messages.create(
    model="claude-sonnet-5-5",
    max_tokens=16000,
    thinking={"type": "adaptive"},
    output_config={"effort": "medium"},
    messages=[{"role": "user", "content": "Schedule five talks in five slots."}],
)
```

At lower effort, Claude Sonnet 5.5 is more likely to skip thinking entirely, so the response may contain no thinking block.